An in-house M&A lawyer inherits a data room stuffed with customer agreements. Her company already pays for contract-reading software, and she wants the grunt work sent there and the results checked before they reach her findings.

The ai-tool-handoff skill in the corporate-legal plugin, part of Anthropic's claude-for-legal repository on GitHub, covers this. It detects when Luminance, Kira or a similar bulk-review tool is in use, hands the high-volume clause extraction to that tool, and then runs quality assurance (QA) on what comes back. How much checking happens depends on the trust level recorded in `~/.claude/plugins/config/claude-for-legal/corporate-legal/CLAUDE.md`, which is set at cold-start from the team's experience with the tool. The skill manages the handoff and the QA only. A human, or the tool's own interface, runs the extraction itself.